**`QueryParams` in Anthropic Java SDK 0.1.0-alpha.7**

`QueryParams` became the type behind query params objects in version 0.1.0-alpha.7 of the Anthropic Java SDK, released on 2025-01-14. The switch to `QueryParams` was marked as a breaking change, so Java code written for an earlier alpha could need updating. The same release also added the message batch delete endpoint to the SDK's API coverage.